**Telling SDK lines apart in a busy community-radio log**

The scheduling server for a community radio station logs everything through pino, and it drafts show blurbs with `claude-opus-5-6`. A volunteer developer wants the library's messages in that same stream, labeled so he can pick them out among hundreds of others.

The Anthropic TypeScript SDK takes a custom logger through its `logger` client option, and a pino child logger works there. Creating the child with the name `"Anthropic"` supplies the label:

```typescript
import pino from "pino";

const logger = pino({ level: "debug" });

const client = new Anthropic({
  logger: logger.child({ name: "Anthropic" }),
  logLevel: "debug"
});
```

`logLevel: "debug"` sends all SDK messages to pino, and `level: "debug"` stops pino's default `"info"` level from hiding the debug ones. One limitation comes with this logger: pino prints only the message text, so request and response headers and bodies won't appear. SDK log messages are meant for debugging, and their format may change between releases.